**What Claude Code needs to know about a crash**

Claude Code needs to understand a developer's technical stack to provide accurate solutions, Anthropic says, so a bug report should list the operating system, language versions, framework details and relevant dependencies. It should also carry the full error message, the stack trace and the exact action that set off the error. Terminal output, browser console errors or IDE error panels can be copied directly into the session. Anthropic's guide on scaling agentic coding presents these steps as ways to overcome what it calls the context gap.